**Does Claude's browser use tool have a dedicated URL with its own data rules, or does it ride on something I already call?**

It rides on the Messages API. The data handling terms for the browser use tool name a single endpoint: `/v1/messages` with the `browser` toolset. You use it by adding one nameless entry to the request's `tools` array:

```json
{"type": "browser_toolset_20260801"}
```

Two statuses attach to that kind of request. It is eligible for zero data retention (ZDR), with restrictions that apply to Covered Models, and it is not HIPAA eligible. The tool is outside HIPAA readiness, although requests that include it are not blocked. The browser itself runs in your own environment, since the tool is client-side.